**Q: To be safe I set `max_tokens` as high as it goes on every Claude Sonnet 5.5 structured-output call. Unused tokens are harmless, aren't they?**

The risk is that they get used. On reasoning tasks with structured outputs (JSON that matches your schema), Claude Sonnet 5.5 at `low` and `medium` effort occasionally keeps thinking until it reaches the limit, so a huge `max_tokens` lets one attempt spend all of it.

Pick the value between two bounds. It must be large enough for the thinking plus the JSON, since thinking counts toward `max_tokens` even when its content isn't returned to you. It should also be no higher than what you're willing to spend on a single attempt. If a response still ends with `stop_reason: "max_tokens"`, treat it as failed and retry.